**Q: Agent view says "Can't open — this session is running in another terminal". I don't remember opening one. What counts as another terminal?**

In Claude Code, that message means a process other than a background session has the conversation open. A terminal where you resumed the conversation qualifies, and so does a `claude -p` run. The session's row in agent view also shows `Open in a terminal`. Claude Code refuses to open the row because a second process would write to the same transcript.

You can continue the conversation where it's running. If you would rather open it from agent view, exit the process that has the conversation open or let it finish, and then try again.